Adspirer Search Ads, a paid search plugin on the Claude marketplace, writes responsive search ad copy and refreshes it, according to its listing. The listing also says that the plugin audits conversion tracking and "flags anything that needs a human call." It does this as an agent for campaigns on Google Ads and Microsoft Advertising (Bing Ads).